A wedding photographer sends sample images to a couple through the chat of a video call. Both sides want a progress bar, one while the file goes up and one while it comes down.

The Zoom Video SDK for Web reports each direction with its own event. `chat-file-upload-progress` fires during an upload, and `chat-file-download-progress` fires during a download. Both carry `fileName`, `fileSize`, `progress` and `status`. The upload adds `receiverId` and an optional `retryToken`. The download adds `fileUrl`, an optional `fileBlob` (a `Blob`) and `senderId`.

```typescript
client.on('chat-file-upload-progress', (payload: {
  fileName: string;
  fileSize: number;
  progress: number;
  status: ChatFileUploadStatus;
  receiverId: number;
  retryToken?: string;
}) => {});

client.on('chat-file-download-progress', (payload: {
  fileName: string;
  fileSize: number;
  progress: number;
  status: ChatFileDownloadStatus;
  fileUrl: string;
  fileBlob?: Blob;
  senderId: number;
}) => {});
```

The status types differ: `ChatFileUploadStatus` for uploads and `ChatFileDownloadStatus` for downloads. The partner-built Zoom plugin for Claude documents both events.